Billing for a Claude Pro to Max upgrade restarts on the day of the upgrade. The subscriber is charged for one full billing cycle of Max, reduced by a prorated credit, meaning a credit proportional to the unused time left on the Pro plan. Subscriptions bought through Google Play are an exception: their upgrades work differently and show no discounted charge.